While building an indexing tool in Rust, Noor runs into behavior in Anthropic's client library that looks like a bug. She also has an idea for a convenience method. She has patched around the bug locally and written the idea in a notebook, unsure who would want to hear about either.

Anthropic asks for exactly this kind of input on the Anthropic SDK for Rust, the `anthropic` crate, which is in public beta and still under development. The channel is a GitHub issue in the repository `anthropics/anthropic-sdk-rust`. Suggestions, bug reports, feature requests and general thoughts all go there. Noor opens https://github.com/anthropics/anthropic-sdk-rust/issues/new and files the bug, then does the same for her feature request. If she would like to contribute to the SDK herself, the repository has a contributing guide.